The monitoring config for a garden center's plant-care assistant has a single field called `reserved_capacity`, and nobody can work out what to type into it. The chain pays for prioritized Claude API capacity under an existing contract, yet one number doesn't seem to describe it.

One number can't, because a Priority Tier commitment, the agreement that gets an organization's requests prioritized over all others, has four parts. It sets a number of input tokens per minute and, separately, a number of output tokens per minute. It has a duration of 1, 3, 6, or 12 months. It names a specific model version. The config therefore needs four fields. Keeping input and output apart matters, since a request is assigned to Priority Tier based on sufficient capacity on both sides. Service tiers are legacy, and these commitments can no longer be purchased.